# Design note: from refusal to retry in the MCP Inspector's OAuth handling

OAuth in the MCP Inspector starts with a refused request and ends with a retry. This note traces the stages in between and the checks on the callback.

**Discovery comes from the server.** The Inspector connects to the MCP server's URL and gets a `401`. If a `WWW-Authenticate` header is present, it supplies `resource_metadata`, the URL of the protected-resource metadata, and optionally the scopes that the request needs. By fetching the protected-resource and authorization-server metadata, the Inspector learns which endpoints exist and which grants are supported.

**Consent happens in the browser.** The Inspector opens the authorization URL, and the user signs in and consents there. The authorization server then redirects to the Inspector's callback URL with an authorization code.

**The callback listener is narrow.** In the command-line client (CLI) and the terminal interface (TUI), the listener responds only to the flow in progress. It disregards a callback whose `state` belongs to some other flow, a callback that arrives a second time, and any request sent to the wrong path. The browser then receives a page stating that sign-in has not finished, never one that claims it did.

**The exchange closes the loop.** The Inspector trades the code for tokens, persists the tokens, and retries the original connect.

**Mid-session retries vary by client.** A server can also refuse a single request after the session is under way, which is called a mid-session challenge. The CLI resends the refused request automatically. The web client leaves that step to the user and asks them to retry the action.